As of 2025-07-23, the Model Context Protocol (MCP) authorization specification gave no answer for machine-to-machine authorization, where nobody is available to authorize interactively. The OAuth client credentials flow had appeared in the first version of the specification and had then been removed in later revisions. This silence was the problem that SEP-1046, "Support OAuth client credentials flow in authorization", set out to fix. SEP-1046 is now Final and stands as a historical record, not as a description of the latest MCP specification.